Galina Antova, co-founder and CEO of the cybersecurity company Kai, outlined where the company's Claude-based platform is headed. "Kai's roadmap expands autonomous defense beyond the CTEM cycle, into domains where the intelligence Kai has already built creates a direct path to deeper, more specialized coverage," she said. CTEM stands for Continuous Threat Exposure Management, a process of identifying, prioritizing, validating and remediating exposures, and Kai built its platform to run that entire cycle.